An engineering director asks Kwame, who administers Claude Code for a logistics company, to make sure Claude doesn't open pull requests or keep pushing fixes to them until the team has agreed on a process. So far he has only posted a request in chat asking people to hold off.

The commands involved are `/ship`, which opens a pull request, reviews it, and works on feedback, and `/steward`, which does that work without the review. Kwame can turn both off for the organization with `skillOverrides` in managed settings:

```json
{
  "skillOverrides": {
    "ship-local": "off",
    "steward": "off"
  }
}
```

The first key is the one to get right. It's `ship-local`, the name of the skill behind `/ship`, and it differs from the command's name. The `steward` key matches its command.